Remote MCP tools are the tools offered by a third-party remote MCP server that a developer has connected to Claude through the MCP connector in the Claude API. Once the connection is in place, these tools follow the same triggering behavior as any other tool. Triggering behavior refers to when Claude uses a tool, and being hosted on a remote server does not give a tool a different one.